A new hire at a design agency can't get Claude's browser extension to work on her company account, and she has reinstalled it twice. The agency's administrator, meanwhile, wants Claude to operate only on a few work sites.

Both situations involve the admin controls for Claude in Chrome on Team and Enterprise plans. The organization's admin controls whether the extension is enabled for the organization. The admin can also restrict which websites Claude is allowed to access, using allowlists of permitted sites and blocklists of forbidden ones. An allowlist matches what this administrator wants.

For the new hire, the next step is a message rather than a third reinstall. A Team or Enterprise user who is unable to install or use the extension should contact their organization's admin.